`computer_20251124`, the earlier computer use tool, is not available on Claude Opus 5.6 or Claude Sonnet 5.6, and Amazon Bedrock is no exception for these two models. It is one of three things they leave out. The 300K batch output option is absent on both. Fast mode is absent too, unless Anthropic's documentation lists it for the model.